**Spotting declined requests among Claude API batch results**

Filtering a Claude API batch for errored results won't reveal which requests were refused. A declined request is reported among the successes, so code that processes the results has to open each message and read its stop reason. A refused one shows the value below, next to a `stop_details` object identical in form to the one on a non-batch refusal:

```json
{"stop_reason": "refusal"}
```

The outer field that can mislead here is `result.type`, which reads `"succeeded"` even though no usable answer came back.